To let Claude Code carry on with its work while an MCP server handles a lengthy job, Anthropic released a public beta on Nov 6, 2026. Under this beta, a long server-side job no longer forces Claude to stop and wait. The feature is called MCP tasks, and it applies when a server chooses to run a tool call as a task.